**Four systems linked to Claude for legal work**

Google Drive, JIRA tickets, Slack messages and Google Calendar were the four sources that Anthropic's lawyers had connected to Claude, according to an article that the company published about its legal team on December 8, 2025. The stated point of bringing this material in was to surface the right context at the right time. The connections ran through the Model Context Protocol (MCP), which pulls information from other systems into Claude.